Incomplete scans fall into three groups in Claude Security pull request reviews on GitHub Actions. Passing remains possible for a sparse checkout or a scan that skipped a top-level folder. Lost agents or an unverified report cause failure unless failing on findings is turned off entirely. Four conditions cause failure whatever the setting: a failed scan, a run outside auto mode, a report below the job's `scan_effort`, and no complete report, except when the pull request changes no files. The setting is the `fail_on` input, and its value `never` is the one that turns failing on findings off.